# Observing tool calls and session state in Claude Code

Claude Code exposes information about a session through several channels, and version 2.1.119 (April 23, 2026) added fields to three of them: hook inputs, OpenTelemetry events and the status line's input.

The first channel is hooks. The `PostToolUse` and `PostToolUseFailure` hooks receive input about a tool call, and 2.1.119 added `duration_ms` to that input. The value is the tool's execution time. Two things are left out of it: time spent on permission prompts and time spent in `PreToolUse` hooks. A call that waited a long while for approval and then ran quickly therefore reports a small number.

The second channel is OpenTelemetry, through which Claude Code emits events. Both the `tool_result` event and the `tool_decision` event gained a `tool_use_id` field in 2.1.119. The `tool_result` event alone also gained `tool_input_size_bytes`.

The third channel is the status line, which is given JSON on stdin. That JSON was extended in 2.1.119 with `effort.level` and `thinking.enabled`, so a status line can display those two values.

| Channel | Where | Field added in 2.1.119 |
|---|---|---|
| Hooks | `PostToolUse`, `PostToolUseFailure` inputs | `duration_ms` |
| OpenTelemetry | `tool_result`, `tool_decision` | `tool_use_id` |
| OpenTelemetry | `tool_result` only | `tool_input_size_bytes` |
| Status line | stdin JSON | `effort.level`, `thinking.enabled` |

Someone who wants to time tools looks to the hook input, someone analyzing tool decisions and input sizes looks to telemetry, and someone who wants effort and thinking state on screen uses the status line.